An application developer calls Claude through the Messages API and has not adopted Claude Managed Agents. She has read about a way to reach servers on a company's internal network and has two questions: whether it works with her integration, and who in her company sets it up.

The feature is MCP tunnels, which connect to Model Context Protocol (MCP) servers inside a private network without exposing them to the public internet. Anthropic announced it on May 19, 2026 in research preview, with access by request. MCP tunnels are supported in both Claude Managed Agents and the Messages API, so the API she uses is covered. Management happens in the Claude Console, under workspace settings, and it is done by organization admins. If she is not an organization admin herself, she needs to ask one.